**Experienced with Ruby, new to Claude. When the bytes come from a variable there's no path to take a name from, so how does the upload get named?**

You give it one explicitly. In the Anthropic Ruby SDK, `Anthropic::FilePart.new` accepts a `filename:` keyword, and that is how in-memory data is named when it goes to the Claude Files API:

```ruby
content = "Release checklist: tag, build, publish."

file = client.files.upload(
  file: Anthropic::FilePart.new(content, filename: "notes.txt", content_type: "text/plain")
)
```

Here the string `content` is the file's data, which is exactly how the SDK interprets a plain `String`; it is not opened as a path. `filename:` supplies the name and `content_type:` the MIME type. Use SDK 1.64.0 or later, where `client.files` works without a beta header.